A seller who wants Claude to work with an Amazon Seller Central account can link the two through a plugin on the Claude marketplace. That plugin is named Amazon Selling Partner. Its marketplace page marks it as "Currently in beta" and describes its job as connecting the seller's Seller Central account to Claude.